Kwame, an independent logistics consultant, does not always want a broad range of views on an open question. Some days he already has a particular expert in mind and wants that one perspective. Other days he just wants to look up who is available, or to work with the profile that represents his own experience.

The SuperMe connector for Claude, listed in the Claude marketplace, covers these narrower uses alongside its business-question feature, which finds the people with the most experience on a problem. Its listing names three further options. A user can search profiles and work groups. A user can ask individual SuperMe profiles, which suits the days when Kwame knows whose view he wants. And a user can talk to their own profile. For Kwame, that means looking people up, questioning one of them, and conversing with his own profile are all available from within Claude.